# Two places for permissions in Claude for Android

Claude for Android requests a permission only when a feature needs it, such as accessing your location or reading your calendar. Those permissions are managed in one part of Android's settings and health permissions in another, and knowing which is which shortens troubleshooting.

Ordinary app permissions belong to Claude's own entry in the device settings. If a permission prompt never appears, open Settings > Apps > Claude and verify that Claude has what the feature requires. Two other checks go with this one: the app that Claude needs permissions for must be installed and set up on the phone, and the Android OS should be up to date.

Health permissions are handled separately by Health Connect, Android's centralized platform for health and fitness data. Access is granted by data type, under Settings > Apps > Health Connect > App permissions > Claude. When health data is absent or incomplete, confirm there that the relevant types are shared. Claude sees data from apps that are connected to Health Connect, so Health Connect has to be installed and your fitness apps have to be connected to it.

Some causes of missing health data lie outside both permission screens. The Health Connect integration is in beta and is available only on Pro, Max, and Ultra plans, only to users located in the US, and only on Android 14 or later. Work profiles are a further exception: Health Connect isn't supported when a work profile is in use on an Android device.